Descope is listed as Available for both ID-JAG roles in MCP Enterprise-Managed Authorization. An ID-JAG is an Identity Assertion JWT Authorization Grant, the token an MCP client trades for an access token. On the issuing side, Descope's Agentic Identity Hub issues ID-JAGs for agents through token exchange. On the accepting side, Descope serves as the MCP server's authorization server: it validates each ID-JAG against per-tenant trusted issuers and returns a Descope access token.